**On our previous model we needed `xhigh` effort for good results. Claude Fable 5 finishes the same jobs correctly but feels slow. Is going lower risky?**

Less than you might expect. Lower effort settings on Claude Fable 5 still perform well, often beating what prior models achieved at `xhigh`. A task that completes but takes longer than it should is a good reason to reduce effort, and so is wanting a quicker, more interactive way of working.

Effort is the main control for trading intelligence against latency and cost on this model. Most tasks should start at `high`, the default. Save `xhigh` for workloads that depend most on capability, and run routine work at `medium` or `low`. At `high` and `xhigh`, give `max_tokens` a large value.